**Advanced file analysis in Chat (Claude for Government setting)**

**Advanced file analysis in Chat** lets Claude run code in a sandbox for data analysis in Claude Desktop's Chat. The Claude for Government setting is on by default and only takes effect where **Shell commands** and **Chat in Claude Desktop** are both on. Without it, Claude cannot read Word, Excel, or PowerPoint files that members attach in Chat or keep in a skill. From November 10, 2026, turning it off has no effect for members who have Cowork (the longer-task feature) in Claude Desktop 4.29.0 or later.